Suppose three `define_outcome` events have been sent to a Managed Agents session through the beta Claude API, each setting a goal for the agent. The session object then holds three evaluation entries, one per event. Every entry names what the agent should produce in `description`, identifies the outcome with a server-generated `outc_` ID in `outcome_id`, and gives the current revision cycle in `iteration`, which is 0-indexed, so 0 is the first cycle. These entries live in the session's `outcome_evaluations` array.